An authentication loop is one of the OAuth problems covered in the plugin-dev toolkit's mcp-integration authentication reference for Claude Code plugins. For a Model Context Protocol (MCP) server caught in such a loop, the reference recommends three measures: clear the cached tokens by signing out and signing in, check the OAuth redirect URLs, and verify the server's OAuth configuration.